What does idle mean in Claude Managed Agents, what does terminated mean, and when is resuming possible? All three questions concern the same object, the session. Idle and terminated semantics, the transitions from one status to another, and the resume rules together belong to the session lifecycle. Code that tracks status changes or handles resuming in Claude Managed Agents is working with sessions.